A marketing director's team writes campaign briefs in Claude chat and hands longer tasks to Cowork, all through Claude for Enterprise. Hearing that the newest models need a storage setting changed first, she drafts a ticket asking IT to unlock them.

The ticket is unnecessary for those two surfaces. Anthropic's policy effective June 9, 2026 retains prompts and outputs for 30 days on covered models, which are Mythos-class models and similarly capable future models that Anthropic designates. Claude chat and Cowork through Claude for Enterprise already operate with standard retention, so her team gets access to the new models as they become available. The case differs for Claude Code through Claude Enterprise with zero data retention, and for Cowork accessed through Amazon Bedrock or Google Cloud's Agent Platform, where retention must be enabled in the cloud environment.